**A `model` update overwrites; it doesn't merge**

The `model` value of a Claude Managed Agents (beta) agent can carry three settings beside the model ID: `effort`, `speed` and `inference_geo`. An update to a new model replaces that entire value, and each setting absent from the request is reset. Retrieve the agent beforehand, look at its current settings, and send again the ones worth keeping. If the request includes a setting that the new model doesn't support, the API answers with a 400 error and makes no change to the agent.